A structured test file, for example `tests.json`, holds the tests that Claude creates before it starts the main work on a task that spans multiple context windows. Having Claude write tests first and track them in this format leads to a better long-term ability to iterate. The prompt should also remind Claude why the tests matter, with a line such as the following. The practice comes from Anthropic's guidance for current models, including Claude 4.6 and later models and Claude Haiku 4.5.

```text
It is unacceptable to remove or edit tests because this could lead to missing or buggy functionality.
```